# Decision guide: sign-in choices for built-in connectors in Claude Desktop on 3P

Administrators of Claude Desktop on 3P (third-party) enable a bundled connector by adding an entry to `managedMcpServers` whose `server` attribute names it, for example `microsoft365` or `websearch` (shown as Web search in the app). The fields differ for each built-in server, which leads to the choices below.

**Do you need an OAuth client ID?** For Microsoft 365, `clientId` is required. For GitHub it can be left out, since people are able to connect through their GitHub CLI sign-in.

**Which Microsoft cloud?** The `azureCloud` attribute of a `microsoft365` entry governs sign-in and Graph.

| Tenant | Value | Note |
| - | - | - |
| Commercial Microsoft 365 | `global` | |
| US Government cloud | `us-gov-high` or `us-gov-dod` | Needs your own app registration |

**Long revocable tokens or one-hour tokens?** The `continuousAccessEvaluation` attribute decides which Microsoft Graph tokens the server requests.

- `enabled`, the default, asks for tokens that live up to about 28 hours yet can be revoked within minutes.
- `disabled` stays with tokens that last one hour.

Whether a token is also tied to a network depends on the tenant. A Conditional Access policy on IP named locations or on Global Secure Access compliant networks cuts off a token that is presented from outside that network. A tenant lacking such a policy has no network-based replay protection, so check for one before counting on it. Plan the timing of any switch between the two values, because users have to sign in again afterward.